**Building a cost calculator: which cache-read multiplier goes with which model?**

*Terse answer please. I need a lookup table for Claude prompt caching hits.*

A cache read always costs less than base input, and the factor falls into three groups:

| Multiplier on base input price | Models |
| --- | --- |
| 0.025x | Claude Fable 5.2, Claude Mythos 5.2, Claude Fable 5.1, Claude Mythos 5.1 |
| 0.05x | Claude Opus 5.6, Claude Opus 5.5, Claude Sonnet 5.6, Claude Sonnet 5.5 |
| 0.1x (standard) | All other models |

Key the lookup on the exact version, not the family. Claude Fable 5.1 and Claude Fable 5 share a $10 / MTok base price, yet a hit costs $0.25 / MTok on Fable 5.1 and $1 / MTok on Fable 5.